**Q: What's the "single-player vs. multiplayer" thing in Anthropic's piece on human-agent teams?**

It is the framing of "Building effective human-agent teams," an Anthropic article published on June 24, 2026 in the Perspectives category and tied to the Claude Tag product. "Single-player" describes how Anthropic says AI work had gone until then: one human worked with one agent to accomplish individual tasks. That stayed true even as AI got better at long-running work like coding, research and financial analysis, and spread into the terminal, IDE, spreadsheets and decks. "Multiplayer" is the arrangement the article says work is evolving toward, in which humans and agents work together as a team to achieve shared goals.